**Q: Only prescription drugs get reported on the CRF in the NIH-FDA protocol template's sample wording for concomitant therapy, yes?**

No, the sample wording is broader. The example text in Section 6.5, "Concomitant Therapy," says the medications to be reported in the Case Report Form (CRF) are "concomitant prescription medications, over-the-counter medications and supplements." It defines a prescription medication, for the protocol, as "a medication that can be prescribed only by a properly authorized/licensed clinician." This is example text, provided as a guide to be customized as needed. It appears in the NIH-FDA clinical trial protocol template that Anthropic's anthropics/healthcare GitHub repository bundles with the clinical-trial-protocol skill.